**Q: I've done plenty of deals and mostly care about the cap table and who owns the code. Does diligence-issue-extraction cover both?**

It does, under separate standard check lists. In the corporate-legal plugin of Anthropic's claude-for-legal repository, the skill's corporate checks are cap table accuracy and outstanding options or warrants, board consent requirements for the transaction, stockholder agreement restrictions (drags, tags and ROFR), and subsidiary structure along with intercompany arrangements.

For intellectual property (IP), Claude is told to check the ownership chain, meaning whether assignments from founders and employees are in place. It also looks at open source in the product for copyleft risk, at which key IP is licensed versus owned, and at pending or threatened IP litigation.